The Claude Security Plugin's GitHub Action needs three values from the repository when it signs in through workload identity federation or a cloud provider: the OIDC subject (`<subject>`), the owner's numeric ID (`<owner-id>`) and the repository's numeric ID (`<repo-id>`). Two GitHub CLI calls print them. The first gives the subject, and the second gives the owner ID followed by the repository ID.

```bash
gh api repos/OWNER/REPO/actions/oidc/customization/sub --jq .sub_claim_prefix
gh api repos/OWNER/REPO --jq '.owner.id, .id'
```